**Automatic sync was left off when the marketplace was added**

Adding an organization plugin marketplace on claude.ai without automatic sync is not permanent. The **Sync automatically** switch can be turned on afterward. A **No webhook yet** notice calls for two more selections, in this order: **Configure webhook**, followed by **Enable webhook**. All of these controls are reached by going to **Organization settings** and opening the marketplace from **Marketplaces**.